A new data engineer at a publishing company overhears colleagues talking about one model being the teacher and another the student. She asks what that means for the document search tool her team is building. The terms come from Amazon Bedrock Model Distillation, which Anthropic announced for Claude in preview on December 3, 2024.

In that setup, the "teacher" is Claude 3.5 Sonnet and the "student" is Claude 3 Haiku. Knowledge moves from the teacher to the student, so the faster, more cost-effective model picks up capability from the larger one. Anthropic said this enables customers to run sophisticated tasks at a fraction of the cost, and it named two examples: retrieval augmented generation (RAG) and data analysis. If her team's tool uses RAG, it is one of the kinds of work Anthropic cited.